Six read-only values describe each RBAC (role-based access control) Group that the Anthropic Terraform provider reads: the group's ID, its name, its attached role IDs, how it was created, when it was created and when it was last updated. In that order, the attribute names are `id`, `name`, `role_ids`, `source_type`, `created_at` and `updated_at`. They appear on every entry in `items`, the list returned by the `anthropic_rbac_groups` data source.